Spring cleaning has reached the repository of a hotel concierge chatbot built on Claude Managed Agents. One leftover is a definition for a secrets container that looks unused, and the developer plans to remove the container as a routine tidy-up.

That container is a vault, which holds credentials. The repository is synced with `ant apply`, an Anthropic CLI command that needs `ant` 2.18.0 or later. Removing a vault with `ant apply --prune` archives the vault, and archiving purges the secrets stored in it.

The repository holds no copy to fall back on. A vault file carries only `display_name` and metadata, and `ant apply` never reads credentials. So the developer first checks whether any deployment still lists the vault's `vlt_...` ID in `vault_ids`. A coding agent doing the cleanup never adds `--prune` on its own.